**Q: I'm writing a small dashboard and want to define a type for the response before I make any calls. What exactly comes back when I ask the Claude API for an environment's queue statistics?**

The beta endpoint `GET /v1/environments/{environment_id}/work/stats` (Get Queue Statistics) answers with a `BetaSelfHostedWorkQueueStats` object that has five fields. `type` is the string `"work_queue_stats"`. `depth` and `pending` are numbers. `oldest_queued_at` is a string or null, and `workers_polling` is a number or null, so make those two nullable in your type. The sample 200 response shows the shape, with a placeholder where the timestamp goes:

```json
{
  "depth": 0,
  "oldest_queued_at": "oldest_queued_at",
  "pending": 0,
  "type": "work_queue_stats",
  "workers_polling": 0
}
```